**Briefing for Budget Owners: What Auto Costs in Claude Enterprise**

*Subject:* Auto, the model router that Anthropic released in beta for Claude Enterprise on December 14, 2026. It chooses Claude Haiku 5.5, Sonnet 5.5, or Opus 5.5 for each new chat.

**Pricing.** The router carries no additional charge. Each chat session is billed at the standard rate for whichever model Auto picks.

**Test results.** Anthropic reported at launch that Auto was roughly cost neutral overall in its own testing, and that the outcome varied by organization. One group tended to pay slightly more after enabling it: organizations whose earlier default was a smaller model, like Sonnet or Haiku.

**Intent.** An organization can adopt Auto as a replacement for other model controls, for example a smaller default model for everyone or restricted access to frontier models. Anthropic states that Auto isn't designed to be cheaper than those controls. It is meant to help direct frontier model spend toward the work that benefits most.

**Switching models.** After Auto has picked a model, the conversation generally remains on it in order to preserve the prompt cache. Prompt caching allows Claude to reuse the earlier part of a conversation rather than reprocess it on every message. Because each model has its own cache, a mid-chat switch causes the whole conversation to be reprocessed at a higher cost.

**Measurement.** Admins have a new page in Analytics that shows how usage and spend have changed since Auto was enabled. The same page shows how many members and chats use Auto and which models handle those chats.